**What the On-Call Kit's weather report routine schedules**

The weather report routine in the On-Call Kit (anthropics/oncall-kit) is a message that a human pastes into a channel, asking Claude to run the repository's weather skill on a schedule. A skill, in this kit, is a markdown instruction file telling Claude how to do one job. The routine opens like this in `templates/routines.md`:

```
@Claude every {{10 min}}, run the weather skill from the repo.
```

The double braces mark a placeholder. Ten minutes is only the template's value, and each team fills in its own interval.